`source`, on a row from the Claude API's beta List Effective Spend Limits endpoint (Claude Enterprise organizations only), is the scope from which the member's effective spend limit was inherited. It shares its shape with the row's `scope` field. The `type` of either object is `user` (with `user_id`), `seat_tier` (with `seat_tier`), `rbac_group` (with `rbac_group_id`), `organization_service` (with `service`), `organization`, `workspace` (with `workspace_id`) or `usage_tier`.

```json
"source": {
  "type": "user",
  "user_id": "user_01WxYzAbCdEfGhJkMnPqRsTu"
}
```